**`client.beta.organization.federation.rules` (Anthropic TypeScript SDK)**

`client.beta.organization.federation.rules` is the beta resource for an organization's federation rules. Its `create`, `retrieve`, `update` and `archive` methods each return a `BetaFederationRule`, and its `list` method returns a `BetaFederationRulesPageCursor`. `create` and `list` take only a parameters object, while the other three take `federationRuleID` first. The base path is `/v1/organizations/federation_rules`.

```ts
client.beta.organization.federation.rules.create({ ...params });                     // POST base path
client.beta.organization.federation.rules.list({ ...params });                       // GET base path
client.beta.organization.federation.rules.retrieve(federationRuleID, { ...params }); // GET .../{federation_rule_id}
client.beta.organization.federation.rules.update(federationRuleID, { ...params });   // POST .../{federation_rule_id}
client.beta.organization.federation.rules.archive(federationRuleID, { ...params });  // POST .../{federation_rule_id}/archive
```